A data engineer at a hotel group on Claude Enterprise wants to feed staff adoption numbers into a reporting tool, and she plans to generate the credential herself during lunch.

She needs an Analytics API key for the Claude Enterprise Analytics API, and only the organization's primary owner can turn that API on and create such keys. She can send the owner these steps:

1. Sign in to claude.ai as the primary owner.
2. Open the API settings page (**API** under **Organization settings**) at claude.ai/admin-settings/api-access.
3. Turn on the **Analytics API** toggle.
4. In the **Keys** section, click **Create key**.
5. Name the key, select the `read:analytics` scope, and click **Create**.
6. Copy the displayed secret and store it in a secrets manager.

Her reporting job then passes the secret in the `x-api-key` header, along with the `anthropic-version` header.